During an estate auction, lot 42 is withdrawn. The developer of the bidders' help agent handles such news by gluing a reminder onto every later question, afraid that a single note would last for only one reply.

A `system.message` event in Claude Managed Agents (beta) removes the repetition. It appends system-level context that holds for the current turn and for the turns after it, so it is sent once:

```json
{"events": [{"type": "system.message", "content": [{"type": "text", "text": "Lot 42 has been withdrawn."}]}]}
```

Support is checked against the agent's primary model alone, and no other model counts. That primary model must be Claude Opus 4.8 or later, Claude Sonnet 5.5 or later, Claude Haiku 5.5, or Claude Fable or Claude Mythos in version 5, 5.1 or 5.2. An agent whose primary model is Claude Sonnet 5 does not qualify.